**Printing each message of an automated tool conversation in C#**

Watching a tool conversation unfold in C# takes an `await foreach` loop over a runner object. The Claude C# SDK builds that object from message parameters (model, token limit, a `BetaUserMessageParam`) followed by the tools as a distinct second argument. The method is `client.Beta.Messages.ToolRunner`, the entry point to the beta tool runner, which executes tools when Claude calls them and handles the request/response cycle.

```csharp
var parameters = new MessageCreateParams
{
    Model = Model.ClaudeOpus5_6,
    MaxTokens = 1024,
    Messages =
    [
        new BetaUserMessageParam { Content = "Is it sunny in Lisbon?" },
    ],
};

// Both tools are BetaRunnableTool instances defined earlier.
var runner = client.Beta.Messages.ToolRunner(parameters, [getWeatherTool, calculateSumTool]);

await foreach (var message in runner)
{
    Console.WriteLine(message);
}
```